A data engineer at a game studio wants one timeline for each of the studio's agent deployments, but he has only a long mixed list of events and is unsure which field to group by. In the Claude API's compliance activity feed (`GET /v1/compliance/activities`), the answer is `deployment_id`. Every activity whose type begins with `platform_agent_deployment_` carries this required string, which identifies the agent deployment on the API platform that was affected. It takes the form "depl_01HX...". Two fields of one such activity look like this:

```json
{
  "type": "platform_agent_deployment_updated",
  "deployment_id": "depl_01HX..."
}
```

Because the field is required on all seven deployment types (created, updated, archived, deleted, paused, unpaused and run triggered), he can bucket the entries in the response's `data` array by that value. Agent session activities are identified by `session_id` instead.